# Worked example: one laptop with remoteFileDownloads unset in Claude Desktop

The `remoteFileDownloads` key decides which files a Claude Desktop user can download from an SSH host or a WSL Code session. This example follows a company laptop on version 6.6395.0 or later where nobody has set it.

**Monday.** The laptop is enrolled in MDM, and a script copied the local configuration file onto it. Claude Desktop finds no sign of an administrator, since MDM enrollment alone isn't one, so the unset key means `all`. The user downloads a 40 MiB `.pdf`. Before 6.6395.0, the same device would have had `limited`.

**Tuesday.** IT deploys Claude Code managed settings to the laptop while the app is open. At the next download, the app switches to `limited`. The 40 MiB file now exceeds the 25 MiB cap for `.pdf`, `.docx`, `.xlsx`, and `.pptx`; images stop at 10 MiB and text files at 1 MiB.

Any of these signs would have meant `limited` too, as would an inability to check for them:

* A Claude Desktop profile or policy in a managed location, including a per-user one, with any keys.
* Configuration from a bootstrap server or the Enterprise Admin Console.
* A file, profile, or policy in one of Claude Code's policy locations on the device.
* A `SOFTWARE\Policies\Claude` or `SOFTWARE\Policies\ClaudeCode` registry key in `HKLM` or `HKCU`, or the directory for Claude Code's `managed-settings.json`, even when empty.

Server-managed settings wouldn't have counted, nor would managed settings on the SSH host or in the WSL distribution.

**Wednesday.** IT removes the settings and their directory, leaving no sign. The open app stays on `limited` until its next launch, when the unset key means `all` again. Setting the key to `limited` explicitly would have limited downloads on all three days.